The maintainer of a library for museum audio-guide scripting has sketched a lookup table that switches exhibit-note recall on or off depending on where each museum gets Claude. She dreads keeping it current.

For Claude's memory tool, every row would hold the same value. The tool, which lets Claude keep files under `/memories` that persist between sessions, is offered on seven platforms:

- Claude API
- Amazon Bedrock
- Amazon Bedrock (bedrock-runtime)
- Claude Platform on AWS
- Claude Models on Google Cloud (Anthropic managed)
- Claude Models on Google Cloud (Google managed)
- Microsoft Foundry

Each of the seven has identical support: the Messages API, status Available, all models. Storage is client-side, so the library supplies the handler that runs Claude's file requests, and that handler must validate every path so that nothing outside `/memories` is reached.